The finance lead at a furniture retailer approves forty dollars for speed experiments on its Claude API assembly-help assistant. The developer reads that as permission to make every customer conversation slightly more expensive.

Those are two separate amounts. The forty dollars is a measuring budget: it covers the billed test runs inside it and nothing beyond. A cost limit per task says how much more each task may cost once a change is live, and the budget does not set it.

`/claude-api latency-optimize` treats the per-task limit as no extra cost unless the developer names a limit or says speed at any price. A lever that costs money, such as fast mode, is therefore proposed with its price and is not written into the code. It stays a priced proposal until the retailer chooses a limit that covers it.